**I'm new to this. How many containers should I expect when I try Claude's MCP tunnels locally, and what is each one?**

Expect three. The quickstart for MCP tunnels on Claude Platform (currently in research preview), which connects Claude to a private MCP server, declares three services in `docker-compose.yaml`:

- `mcp-proxy` is the proxy, which terminates inner TLS and holds the routes to your MCP servers.
- `cloudflared` registers the tunnel connections.
- `hello-mcp` is the sample MCP server that Claude calls.

The first two together form the two-container tunnel stack, and `hello-mcp` runs alongside them. All three services carry the same restart policy:

```yaml
restart: unless-stopped
```